An event-planning app wants an organizer to sign off before its agent emails invitations to the whole guest list. The developer has been asking the agent in the prompt to check first, and wants a real gate.

Claude Managed Agents (beta) provides one through permission policies. With `always_ask` on the custom email tool, each call arrives with `evaluated_permission` set to `"ask"`. The application must settle that call by sending a `user.tool_confirmation` event, and it sends the emails only if it approved. In the Python SDK, approval passes the call's event ID as `tool_use_id`:

```python
client.beta.sessions.events.send(
    "sesn_011CZkZAtmR3yMPDzynEDxu7",
    events=[
        {
            "type": "user.tool_confirmation",
            "tool_use_id": "sevt_011CZkZbMpR8aS3Wtv5Yq2Ln",
            "result": "allow",
        },
    ],
)
```

If the organizer declines, the app sets `result` to `"deny"`, can explain why in `deny_message`, and leaves the tool unexecuted. An `auto` policy also yields `ask` when the server reaches no determination.